# The listeners of a self-hosted Claude Managed Agents server

In self-hosted Claude Managed Agents, which is available by request through your Anthropic account team, you run the server, its database, and the sandboxes. Workers are programs that take work from the server and run the agent's shell and file tools in those sandboxes.

Your applications and your workers open connections to the server, and the server never connects to a worker. Anthropic has no remote access to the server or to its log.

**API requests.** The server takes these on a single address and port. The default is `127.0.0.1:8400`, which only the same machine can reach. The `server.addr` setting changes both the address and the port.

**The console.** This webpage is on by default, can be turned off, and shares the address and port of the API. Loading the page takes no credential, so anyone who can reach the address can load it. To do anything in the console, a person signs in through your identity provider.

Two more listeners exist, and the server opens each one only if you turn it on.

**Prometheus metrics.** This endpoint asks for no credential, so its listening address decides who can reach it. With `OTEL_METRICS_EXPORTER` set to `prometheus` and no address set, it listens on `localhost:9464`, reachable from the same machine only.

**The egress gateway listener.** The egress gateway is an optional proxy between your sandboxes and the internet. The server listens for it on a separate port, by default port 8410 on every interface, and asks for the gateway's key.

Of these defaults, port 8410 is the only one that isn't limited to the local machine.